**Migration note: reporting after developers move to Claude Enterprise sign-in**

*Situation.* A company has been reporting on Claude Code through the Claude Code Analytics API, with developers authenticating against its Claude Console organization. Most of them will now sign in through the company's Claude Enterprise plan, while a few keep authenticating against the Console organization.

*What the existing job will show.* The Claude Code Analytics API tracks Claude Code usage on the Claude API only, and only where it was authenticated against the Console organization. Developers who switch will drop out of new results, because an Enterprise sign-in, like any Claude subscription sign-in, is attributed to the claude.ai organization.

*A filter that won't help.* Selecting records where `customer_type` equals `subscription` does not recover the moved users. Records with that value and records with `api` both describe Console-authenticated usage.

*What to add.* Read the migrated developers' Claude Code activity from the Claude Enterprise Analytics API. It needs an Analytics API key, which is a different credential from the Admin API key. The company qualifies only because it is a Claude Enterprise organization; other plans have no access to that API.

*What to keep.* Leave the Claude Code Analytics API job running for the developers who remain. Its calls carry no charge. Its history is also retained without a specified deletion period, so the days before the move can be requested as a baseline, one `starting_at` date per request.